Working through the Claude Academy course on Claude with Google Cloud's Vertex AI, a technical writer named Lena wants the example server's Markdown rewrite to run on one particular document. She is unsure where to say which document she means.

The example MCP (Model Context Protocol) server has a prompt named "format" that expects a `doc_id` parameter. The Python client supplies that value in the arguments dictionary given to `get_prompt`:

```python
async def get_prompt(self, prompt_name, args: dict[str, str]):
    result = await self.session().get_prompt(prompt_name, args)
    return result.messages
```

For Lena, `prompt_name` is `"format"` and `args` looks like `{"doc_id": "her-document-id"}`. In the course's `mcp_server.py`, the server interpolates the value between `document_id` tags inside the prompt, so the messages she gets back already identify her document.